An energy company applied to an Anthropic program from the Claude organization that hosts its maintenance scheduling agent. After approval, a second team, which builds a procurement assistant in a different organization, expects to be covered automatically because it belongs to the same company.

On Claude Platform, Enterprise Frontier Safeguards (EFS, in beta) doesn't spread that way. An organization can use EFS only after it is linked to the company in the Verification Portal, Anthropic's site for applying to programs.

The procurement team's organization therefore needs to be on the list of organizations to link during setup. The company can't undo a link itself, so that list deserves care. If the company picks a new organization instead, the portal usually creates it at the moment the terms are accepted. Leaving the terms screen with **Finish without terms** or **Cancel** creates no new organization.